**How to plan a Claude Enterprise MCP tunnel rollout on a mixed amd64 and arm64 cluster**

Suppose a Kubernetes cluster has Linux nodes of both architectures, and the plan is to deploy MCP tunnel release 3.0.0 with Helm.

1. **Check for a research preview tunnel.** If the organization already has a tunnel in claude.ai, open its page. It is a research preview tunnel when the page carries a **Beta** badge, shows **Beta token**, or contains no **Connect tokens** section. In that case, read "Upgrading from research preview" before continuing.

2. **List what the release contained.** Anthropic shipped 3.0.0 on December 15, 2026, with these parts:

   | Role | Name | Version |
   | --- | --- | --- |
   | Helm chart | `tunnel` | `3.0.0` |
   | Proxy image | `tunnel-gateway` | `v1.0.0` |
   | Tunnel client image | `tunnel-client` | `v0.4.9` |

3. **Compare platforms.** The two images in that release were made for `linux/amd64` and `linux/arm64`, which matches both node types in this cluster.

4. **Record the chart digest.** A digest is the `sha256:` value published alongside a component's version. For chart `tunnel` `3.0.0` it was `sha256:0a37c8cdadc366611c92db24d0c13bb616484d036acf7454b1d275fe9d92aa17`.

5. **Verify the release, then deploy.** Verification comes before deployment. The step does not depend on the install method, so if the team later adds a Linux host with Docker Compose, it follows the same verification procedure that it used for Helm.